Lena maintains a Python service for an events agency and habitually turns on experimental API features by hand-writing headers through `extra_headers`. Now she wants Claude to produce downloadable slide decks and is unsure which flags to send.

For Claude Skills (packaged instructions, code and resources, such as the `pptx` Skill), the Claude Cookbook tutorial of October 14, 2025 uses the `betas` parameter of `client.beta.messages.create()` in place of `extra_headers`. It passes three values: `code-execution-2025-08-25` enables code execution, `files-api-2025-04-14` is needed to download the generated files, and `skills-2025-10-02` enables Skills.

```python
response = client.beta.messages.create(
    model="claude-sonnet-4-6",
    max_tokens=4096,
    container={"skills": [{"type": "anthropic", "skill_id": "pptx", "version": "latest"}]},
    tools=[{"type": "code_execution_20250825", "name": "code_execution"}],
    messages=[{"role": "user", "content": "Create a 2-slide deck for a conference sponsor"}],
    betas=["code-execution-2025-08-25", "files-api-2025-04-14", "skills-2025-10-02"],
)
```

This is the Anthropic Python SDK's beta API, and the code execution tool must stay in `tools`.